The Databricks Functions Server connector lets Claude run Unity Catalog functions. These are custom Python or SQL functions that an organization has written in its Databricks workspace for specific calculations, data transformations or calls to external APIs. By executing them, Claude applies the organization's proprietary metrics and company-specific logic uniformly in all analyses. If a team has built a customer health score function, for instance, Claude can use that same function each time the score is needed.